**Decision guide: does the Klue plugin match the need?**

Someone browsing plugins in the Claude marketplace on claude.com can check the Klue plugin against four questions, each answered by its listing.

*Is the work competitive research?* That is the job the plugin is listed for. Its description opens with the words "Competitive research for Klue", so the research is tied to Klue by name.

*Is the person who needs help a seller?* Sellers are the stated audience. The listing's phrase for what the plugin offers is "grounded seller guidance".

*Does the question fall under one of the listed topics?* The guidance covers buyer feedback, deals, win/loss, objections, positioning and competitors. A seller who wants guidance on an objection is asking about one of these six topics, and so is a seller who wants guidance on a competitor or on a deal.

*Is a link to Klue's MCP wanted?* The plugin includes one. According to the listing, the seller guidance comes "with a connection to Klue's MCP".

Two further details concern where the plugin comes from. Klue itself makes the Klue plugin, and the marketplace listing marks it "Anthropic verified". A person who wants to know who built it and whether it bears that label will find both answers on its page at claude.com/marketplace/plugins/klue.